# Attribution on commits and pull requests in Claude Code

Claude Code adds attribution to git commits and pull requests. By default a commit receives a git trailer such as `Co-Authored-By`, and a pull request description receives plain text. The `attribution` setting customizes this. It is valid in any settings file (user, project, local or managed), and while it is unset Claude Code uses its standard attribution.

In its usual form the setting is an object whose parts are set separately. `commit` is a string for commits, `pr` is a string for pull requests, and `sessionUrl` is a Boolean for the session link. The following `settings.json` treats each part differently:

```json
{
  "attribution": {
    "commit": "Generated with AI\n\nCo-Authored-By: AI <ai@example.com>",
    "pr": "",
    "sessionUrl": false
  }
}
```

Here the commit attribution is replaced with custom text, the empty `pr` string removes the pull request attribution, and `sessionUrl: false` drops the session link.

The setting also accepts the bare value `false`, which turns off the commit trailer, the pull request text and the session link together. That form needs Claude Code v2.1.281 or later. An earlier version rejects it and skips the whole user, project or local settings file in which it appears.

These lines can be outranked by what you tell Claude directly. Claude Code informs Claude that your own instructions about attribution, such as a rule in CLAUDE.md or in memory, take precedence over the commit and PR lines. The exception is a line set in managed settings, the ones your organization deploys: your instructions are not given precedence over such a line.